**My worry is that once I connect GIS Cloud, Claude will edit or delete my layers on its own without asking. Is that how it works?**

Not according to GIS Cloud's Claude marketplace listing. It says the GIS Cloud MCP server, through which Claude acts in GIS Cloud, uses a propose-confirm model: a change is proposed first, and you approve every write. Destructive actions get extra visibility because they are clearly flagged. On the access side, the listing says the server uses account-scoped OAuth access. These are the listing's own descriptions of how the integration behaves, so by its account an edit or deletion goes ahead with your approval.